**Routers and fallbacks from Claude Fable 5.2 to Claude Opus 5**

A router or fallback path can hand a conversation from Claude Fable 5.2 to Claude Opus 5. Claude Opus 5 can't read Claude Fable 5.2's thinking blocks, so the turns after the switch run without them. The API removes those blocks before the model receives the request, the request succeeds, and the dropped blocks aren't billed. The opposite move behaves differently: Claude Fable 5.2 reads Claude Opus 5's blocks and keeps that earlier reasoning.